`<config_dir>/configs/<profile>.json` is the config file of an Anthropic profile, the named configuration that the Claude SDK and `ant` CLI share. `<config_dir>` stands for the SDK's configuration directory. Five items live in the file: `version`, the `authentication` block, `organization_id`, `workspace_id`, and `base_url`. The file is classed as non-secret, which makes it safe to commit to source control or to build into an image.